**Q: We have an agent that spawns session threads, and I'm trying to see from Terraform what it's allowed to spawn: only agents we've saved, or ones it makes up on the spot too? Which fields tell me?**

Look at `multiagent.multiagent_20261001.subagents.enabled` in the `anthropic_beta_agent` data source of the Anthropic Terraform provider. That block has two read-only attributes, one for each half of your question.

The first, `inline_agents`, says whether the agent can define inline agents when it spawns session threads. Inline agents are not saved. The second, `predefined_agents`, is a list of saved agents that this agent can spawn as session threads, and each entry is resolved to a specific version. The enclosing `subagents` attribute says whether the Claude Managed Agents agent can spawn session threads at all, through its `disabled` and `enabled` blocks.